Nine tools handle search. The portfolio has two of them, `search_portfolio_items` and `search_portfolio_history`, and requests have two more, `search_customer_requests` and `search_solution_requests`. The other five are `search_capabilities`, `search_metadata`, `search_objectives`, `search_timeframes` and `search_user_views`. Together they form the search group among the tools that the Claude marketplace lists for the Dragonboat plugin.